An owner's stored `Output preference`, found in the `## Business context` block, decides what form a full growth report takes. A markdown file is never the fallback choice, and the full report is delivered next to the chat summary rather than in its place. The underlying rule lives in a shared style guide, `../../shared/artifact-style.md`. These delivery instructions for Claude belong to growth-pulse, the sales and marketing check-in skill in Anthropic's Small Business plugin (GitHub repository anthropics/knowledge-work-plugins).